**Q: I'm new to the Brand Voice plugin and find worked numbers easier than formulas. How would an official guide score against a sales call in discover-brand?**

The source-ranking reference for the discover-brand skill, in Tribe AI's Brand Voice plugin for Claude Cowork, works through two made-up examples under default weights. The factor order is recency, explicitness, authority, specificity and consistency, multiplied by the category's trust weight.

A recent brand guidelines document in the AUTHORITATIVE category (trust weight 1.0):

```
(1.0×0.30 + 1.0×0.25 + 1.0×0.20 + 0.7×0.15 + 0.7×0.10) × 1.0 = 0.925
```

A recent Gong sales-call transcript in the CONVERSATIONAL category (trust weight 0.6):

```
(1.0×0.30 + 0.2×0.25 + 0.4×0.20 + 0.7×0.15 + 0.4×0.10) × 0.6 = 0.345
```

Both score 1.0 on recency and 0.7 on specificity. The transcript falls behind on explicitness, authority, consistency and trust weight.